**So at AirOps the model has to act as the grader as well as the writer?**

Yes. AirOps, which produces marketing content aimed at visibility in AI search, scores every piece against dozens of checks before it publishes. Examples include paragraph structure, source citations, and whether the core answer appears in the first 150 words. Because of that process, the platform needed a single model that could do two jobs: generate content that met these standards, and evaluate content against them ahead of publication. Anthropic's AirOps case study says Claude fills both roles on the platform.